When Claude Duet usage has run down your plan's allowance during the research preview, you can refill the five-hour session limit and the weekly limits together. Open **Settings > Usage**, either in Claude Desktop or on the web, and use one of the refills Anthropic added to your account. How many you have depends on the plan: one on Max or Ultra, three on Pro. December 15, 2026 is the expiry date for whatever you haven't used. These refills are called limit resets.